**Deciding whether Claude Desktop migrates users' earlier work**

Whether users' earlier Claude Desktop work is migrated or skipped in a move to the Enterprise Admin Console comes down to one control. The starting state varies with the inference provider, and an imported configuration file may turn it on or off. The right moment to verify it is after **Replace configuration** is clicked and before anyone signs in. The control is the **Automatically import earlier third-party sessions** switch, under **Claude.ai data import** on the **Capabilities** page of **Organization settings > Desktop 3P**.